After two mergers, a car-rental company has a Java fleet system, a C# depot application and a PHP booking site. Each team wants Claude to run maintenance commands, and they would like one thing to search for in their SDKs.

That thing is `ToolBash20250124`, the class that declares the Claude API bash tool in all three languages.

Java, from `com.anthropic.models.messages`:

```java
.addTool(ToolBash20250124.builder().build())
```

C#, from `Anthropic.Models.Messages`:

```csharp
Tools = [new ToolBash20250124()]
```

PHP:

```php
tools: [new \Anthropic\Messages\ToolBash20250124()]
```

Each stands for `{"type": "bash_20250124", "name": "bash"}`, and none takes a schema, because the input schema is built into the model. Declaring the tool runs nothing. Every team writes code that receives the `tool_use` block, executes the untrusted command in an isolated environment with an allowlist of executables, and replies with a `tool_result`.